**Q: We route between Claude models. If a compacted conversation goes to a different one and the call succeeds, is the retained reasoning still being used?**

Acceptance and verification are separate. An on-demand `compaction` block (beta `compact-2026-09-04`) is accepted on any model that supports the beta, with any later `system` or `tools`. The `thinking` blocks in the kept turns, meaning those after the summary, verify only when all three conditions hold:

1. The model now handling the request can read that thinking.
2. Every compaction request since the thinking was produced ran on a model with preserved thinking.
3. `system` and `tools` are still what the compaction request had. The one exception is a `defer_loading: true` tool that nothing has referenced.

A successful response therefore doesn't show that the earlier reasoning was used.